Wait, or switch versions? In the Plugins API for Claude Enterprise organizations, the error tells you which response fits a content-scan problem. If the version's `content_scan` still reads `processing`, the request can be sent again after the scan ends; that case returns `409` with the code `scan_pending`. If the scan blocks the version from being served, selecting a different version is one way forward; that case returns `400` with the code `scan_failed`. Both codes are found in `error.details.error_code`.